**Getting an MP4 explainer from a prompt**

A 30-second explainer of a quarterly report, a moving chart for a board deck, or an onboarding walkthrough of a product can be requested from Claude with a prompt. What comes back is an animation that plays like a short video. Changes are made either by hand in the editor or by asking Claude, and the finished piece downloads in MP4 format. Entering "/motion" in Claude's message box surfaces the option. The feature is Claude Motion, in beta since October 8, 2026.